An existing Claude Enterprise organization that doesn't want web search switched on has a deadline to act. Anthropic announced on December 16, 2026 that the feature would turn on January 15, 2027 for organizations that haven't saved a setting. To prevent that, the organization opens Organization settings > Capabilities ahead of January 15 and selects "Keep disabled."